The monthly working session of the Model Context Protocol (MCP) Governance Working Group is a standing slot, and an empty agenda is not a reason to cancel it. There is one trigger for change: if three sessions in a row attract neither attendees nor agenda items, the Leads propose to the Core Maintainers that the group meet less often or retire.